Lines labeled `Comment:`, `Violated Categories:` and `Explanation:` make up the printout for every violation that Claude detects in Anthropic's Python batch moderation example for the Claude API. The comment text comes from the submitted list, `user_comments`. The categories are combined into one comma-separated string, and the explanation is taken from Claude's reply.

```python
for violation in response_obj["violations"]:
    print(f"""Comment: {user_comments[violation["id"]]}
Violated Categories: {", ".join(violation["categories"])}
Explanation: {violation["explanation"]}
""")
```

One such group is printed per entry in the parsed reply's array, `response_obj["violations"]`.